The API reference for Zoom's Meeting SDK for Unreal lists many wrapper interfaces and controllers, according to the Unreal Reference Map in the Zoom plugin of Anthropic's knowledge-work-plugins repository. The Unreal integration has a C++ wrapper and a Blueprint wrapper, and the map says the reference explicitly documents which methods are available across the two.